A museum's communications officer has to tell the board which of the museum's social channels is growing fastest and which draws the most response. The numbers sit in separate accounts.

For this comparison he can use Windsor.ai for Social Media, a connector in the Claude marketplace. Its listing calls it a "focused workspace for organic social," organic meaning unpaid posts. It connects a user's Instagram, Facebook, TikTok, YouTube, LinkedIn, Threads and Google Business Profile accounts so that the user can compare reach, engagement and follower growth across channels. Once the museum's accounts are connected, the officer asks Claude for reports on each one, such as Instagram followers and reach, TikTok follower changes, and follower growth on Facebook Pages and LinkedIn Pages, and sets the results side by side for the board.